**Descope plugin in the Claude marketplace**

The Descope plugin is a set of Descope authentication skills offered in the Claude marketplace, where it appears under the categories Engineering, APIs and Code. According to its listing, the skills cover integration, migration from Auth0, Okta, WorkOS, Stytch, PingOne, Frontegg and FusionAuth, Terraform, FGA (fine-grained authorization) schemas, security review, BYOS ("Bring Your Own Screen") custom UI, and Descope flows.